Before Claude offers any employment law help during plugin setup, it asks two things: "where are your people, and what have you already dealt with?" The reason it gives the user is that in employment law, more than in other practice areas, the honest answer is often "it depends," so useful guidance has to wait until Claude has the map. This opening is written into cold-start-interview, the setup skill of the employment-legal plugin in Anthropic's claude-for-legal repository.